**Self-test: disabling operator-only authentication**

In Linked billing (Claude Platform OAuth, a Beta Service), operator-only authentication is the default that lets your operator service account bill a linked customer without that customer's access token. These questions cover turning it off.

**1. Where is the control?**
In the Claude Console, on the app's **Client authentication** tab, under the operator service account. It is labeled **Disable operator-only tokenless authentication** and asks for confirmation in a dialog box.

**2. The Console accepted the change. Does that prove every customer can still be billed?**
No. It looks only for `billing:attribution`, `offline_access` and a default workspace. You confirm beforehand that your store has a refresh token for each linked customer and that their access tokens work.

**3. After the change, one customer's refresh token is deleted by mistake. What follows?**
You cannot bill that customer until they link again.

**4. Someone clears the app's default workspace. Who is affected?**
Every customer. Refreshes stop, and requests fail as access tokens expire. Turning off **Offline access** has the same effect.

**5. A forgotten nightly job still sends `bill_to: "user_profile"` from the service account alone. What does it receive, and how would you notice?**
It gets `403 user_profile_not_billable`. The customer continues to show as **Linked**, so watch your logs for the error.

**6. Is the service account now useless, and is the change permanent?**
Neither. It can still manage user profiles and send requests that you pay for, and switching the same setting off returns the app to the default.